# Design Note: Putting a Gateway in Front of Claude Code

A team routing Claude Code through a custom proxy should expect some request behavior to differ from a direct connection to the Anthropic API.

**Hint headers.** Gateway hint headers include `x-claude-code-request-class` and `x-claude-code-compaction`. Claude Code sends them by default on a direct connection to the Anthropic API. To get them on a custom proxy, or on a third-party provider such as Amazon Bedrock or Claude Platform on AWS, set `CLAUDE_CODE_GATEWAY_HINT_HEADERS` to `1`. A value of `0` suppresses them on every connection, direct ones included. The variable needs v2.1.273 or later.

**Model discovery.** `CLAUDE_CODE_ENABLE_GATEWAY_MODEL_DISCOVERY` turns on a startup request to the gateway's `/v1/models`. That request times out after `3000` milliseconds by default. For a gateway that takes longer than three seconds, raise `CLAUDE_CODE_GATEWAY_MODEL_DISCOVERY_TIMEOUT_MS` (v2.1.269 or later). Only plain digits count; `0`, a negative number or any other spelling leaves the default in place.

```bash
export CLAUDE_CODE_GATEWAY_HINT_HEADERS="1"
export CLAUDE_CODE_GATEWAY_MODEL_DISCOVERY_TIMEOUT_MS="8000"
claude
```

**Compression.** On direct connections, Claude Code gzip-compresses large request bodies bound for `api.anthropic.com`, covering Claude API, telemetry and artifact publish requests. It skips compression when requests go through a proxy, when a client certificate is configured, or when `NODE_EXTRA_CA_CERTS` is set. The case left over is a TLS-inspecting proxy that Claude Code can't detect. If such a proxy mishandles compressed requests, set `CLAUDE_CODE_GZIP_REQUEST_BODIES` to `0`.